Preparing a document and sending it for signature from Claude is covered by eight tools in the RIA Sign plugin. Four of them send: `send_document`, `send_contract_text`, `send_structured_contract` and `send_template`. Two concern uploads, `request_upload_url` and `upload_file`, and two concern the contract itself, `analyze_contract` and `generate_contract`. RIA Sign delivers signature requests over WhatsApp, and a send produces real messages to signers.